The Amplitude interactive connector is one of the tools Anthropic listed on January 26, 2026 as usable directly in Claude through MCP Apps, which places a tool's interface inside the conversation. With it, a user builds analytics charts. The user can then explore trends and adjust parameters interactively, which Anthropic describes as a way to uncover hidden insights.